**Enterprise admin. Steps to limit Claude Tag to certain roles?**

The setup covers three console pages and needs an Enterprise plan.

1. Open the **Slack** page (`claude.ai/admin-settings/claude-tag/channels/slack`), go to the **Advanced** tab, and turn on **Restrict to roles with Claude Tag access** under **Access**. Only an Owner can change this toggle.
2. At `claude.ai/admin-settings/groups`, create groups and add the relevant members to them.
3. At `claude.ai/admin-settings/roles`, create a custom role with the **Claude Tag in Slack** capability turned on or off, then pick which groups hold that role in the role editor.

Keep in mind that built-in roles grant the capability automatically, so only members on a custom role without it lose access to Claude in Slack.